**`SDKSessionInfo` in the Python Agent SDK**

`SDKSessionInfo` is the metadata record that `list_sessions()` returns for each past session in the Python Agent SDK (package `claude_agent_sdk`). It has ten properties. Three are typed without `None`: `session_id` (`str`), `summary` (`str`) and `last_modified` (`int`). The other seven can be `None`: `file_size` and `created_at` are `int | None`, while `custom_title`, `first_prompt`, `git_branch`, `cwd` and `tag` are `str | None`.

```python
from claude_agent_sdk import list_sessions

for info in list_sessions(limit=5):
    print(info.session_id, info.summary, info.last_modified)
```